# How to choose where Claude Desktop enforces your MCP lists

An organization restricts MCP servers with two managed lists: `allowedMcpServers` (the allowlist) and `deniedMcpServers` (the denylist). The string setting `desktopMcpServersListScope` decides where the Claude desktop app checks the servers that users add to it against those lists.

1. **Confirm the app version.** The setting requires Claude Desktop v6.28899.2 or later.

2. **Pick a value.**
   - `"code"` checks both lists in local Code tab sessions. Leaving the key unset counts as `"code"`.
   - `"all"` checks both lists in local Code tab sessions and also in Chat and Cowork. In Chat and Cowork the check covers servers in `claude_desktop_config.json` but not desktop extensions. From Claude Desktop v7.37095.0, `"all"` also covers SSH sessions.
   - `"off"` checks only the denylist, in local Code tab sessions. This value is reliable only in certain managed sources, such as server-managed settings or an MDM or OS-level policy, and Claude Desktop can read it as `"all"` if `managedSourcesBehavior` is `"merge"` in any managed source.

3. **Write it in managed settings.** The key is managed-only, so it doesn't belong in user, project or local settings files. This `managed-settings.json` extends an allowlist to the `claude_desktop_config.json` servers in Chat and Cowork:

```json
{
  "allowedMcpServers": [{ "serverName": "tickets" }],
  "desktopMcpServersListScope": "all"
}
```

4. **Repeat it wherever the lists live.** Set the key, with an identical value, in each managed source that contains your lists. Skip a Claude apps gateway policy even if it holds lists, and don't add the key to any source that has no lists.